**Q: I'm pretty new to architecture work and want to try the system-design skill in Anthropic's Engineering plugin. What sort of information does it look at first, before anything gets designed?**

Its first step is called Requirements Gathering, and it covers three kinds of information.

Functional requirements describe what the system does. Non-functional requirements are listed as scale, latency, availability and cost. Constraints are the practical limits around the project, which the skill gives as team size, timeline and the existing tech stack.

Before a session you could note what the system should do, how large, fast and available it has to be, what it may cost, how many people will build it, the deadline, and which technologies are already in use. The skill is in the anthropics/knowledge-work-plugins repository on GitHub.